**Swapping a thinking budget for something else in an agent**

*Chatty background: our support bot ran for months with a 10,000-token thinking budget, and that number was how we balanced cost against answer depth. We're rebuilding it as a Claude Managed Agents agent. Which dial takes over that job?*

Effort. You set it on the agent's model, and it is what Managed Agents offers in place of a budget. Your old dial was extended thinking (`thinking.type: "enabled"` with `budget_tokens`), which is not available in Managed Agents, so the 10,000 figure has nowhere to go. The thinking mode itself is picked for you: Claude 4.5 models get manual thinking with a fixed budget that can't be changed, and newer models get adaptive thinking.